Rafael manages IT for a chain of bike shops. His prototype lets store managers chat with an inventory agent, using a key from the workspace where all his experiments also live. He is about to launch it for real and asks whether a list of permitted agents is enough.

The Managed Agents MCP server quickstart (TypeScript, anthropics/claude-quickstarts) recommends another layer for production: give the server an API key from a dedicated workspace that holds only the agents it should serve. The reason is that the server's Anthropic credentials can see every agent and every session in their workspace.

With a dedicated workspace, the workspace boundary does the scoping, and the `ALLOWED_AGENT_IDS` allowlist becomes the second line of defense. Rafael sets up a workspace containing only the inventory agent, supplies its key as `ANTHROPIC_API_KEY`, and still names the agent in the allowlist.